Nadia's pull request description runs to twelve paragraphs, and her reviewers still ask why a particular line changed. They keep scrolling between her explanation and the code.

A Claude Code artifact can walk them through the change. An artifact is a live page published from her session to claude.ai, available on Pro, Max, Ultra, Team, and Enterprise plans. It can render a diff or a design change with annotations beside the relevant lines, so reviewers read her reasoning next to the code instead of reconstructing it from a description.

She asks Claude:

```text
Make an artifact that walks through this PR. Render the diff with margin annotations and color-code findings by severity.
```

The artifact stays private to Nadia until she shares it from the page header.